**Q: Zoom Video SDK, Windows, C++. The listener goes on before the session join, right?**

Right. A delegate is the object that implements the SDK's callbacks, and the Zoom plugin's Video SDK Windows samples reference gives the rule "Always register before joining". The call to `addListener` comes first and the call to `joinSession` second:

```cpp
sdk->addListener(new MyDelegate());
sdk->joinSession(context);
```

Here `MyDelegate` is your delegate class and `context` is the session's join configuration. The reference lists this ordering among the patterns common across Zoom's Windows samples, and the minimal `VSDK_SkeletonDemo` pattern follows it too, adding the delegate after initializing the SDK and before joining.